**Q: A colleague told me that every law enforcement request to Anthropic needs an NCMEC number. My case has no NCMEC report, so am I stuck?**

Your colleague overstated it. Anthropic asks for the NCMEC report identifier only if it is applicable. When an NCMEC report applies to your matter, include its identifier in the records request. When none applies, as in your case, there is no identifier to supply.

The other items still belong in your email: the agency's name and location, the contact person's name and phone number, the agency's official request email address, a description and matter type for the legal inquiry, and any relevant documentation such as a subpoena or warrant. You must also be a law enforcement agent authorized to gather evidence in connection with an official investigation.